**Review notes on a draft plan for a Claude latency search**

A team about to compare many latency changes to its Claude workload on an eval submitted these draft rules:

```
Goal: faster
Quality: skip anything that looks risky
Cost: each change must fit the limit
Ties: take the cheapest
```

**The set is incomplete.** A measured search fixes five rules in advance: the wait with its percentile, the quality bar, the per-task cost limit, the meaning of a difference in seconds, and tie-breaking. The draft has nothing on differences in seconds.

**"Faster" is not a rule.** Name the wait and the percentile. A second wait the user watches needs its limit stated and judged by the same test as quality. Any target needs a definition of success, such as the point estimate staying under it in every pass.

**The quality line misuses the bar.** The bar governs what is kept and has no say over what gets tested. Give it a number and a test, for instance that the lower end of the interval over tasks reaches or exceeds the bar.

**Cost is applied at the wrong level.** The limit is checked against whole configurations, each a combination of model, effort and thinking. A per-task cost within measurement noise of the limit counts as within it, and a comparison with today's cost works likewise.

**The tie order is wrong.** Configurations tie when the test for seconds cannot tell them apart. Quality decides first, cost second, and the number of changes from the current setup last.